A systems administrator at a publishing house has locked down what people can type to the company's agents. During a review he asks himself where an intruder would turn once that door is closed.

Anthropic's guide "Zero Trust for AI agents" warns that attackers who cannot manipulate inputs directly target agent configurations instead. Configuration files control agent behavior, which makes them attractive targets. An attacker who gains file system access can modify them to disable security controls, grant excessive permissions, or alter agent instructions.

The guide pairs two defenses against this. Integrity protections detect and prevent unauthorized configuration changes so that configurations remain trustworthy. Recovery capabilities restore known-good states when attacks succeed. Both are needed, the guide reasons, because prevention and detection assume agents operate correctly, and compromise can occur despite those controls.